A startup that sells a code-review bot wants a monthly table showing, for each model, what went to cached reads, other tokens, and tools. The developer planned one query per category.

A single call to the cost endpoint of the Usage and Cost Analytics API (beta) covers it. Group by `model`, `cost_type`, and `token_type` with the Python SDK:

```python
client = anthropic.Anthropic()

rows = client.beta.organization.analytics.cost.list(
    starting_at="2026-09-01T00:00:00Z",
    ending_at="2026-10-01T00:00:00Z",
    group_by=["model", "cost_type", "token_type"],
)

for row in rows:
    print(
        f"{row.group.model} {row.group.cost_type} {row.group.token_type}: {row.cost.amount}"
    )
```

For each model, the response has five rows whose `cost_type` is `tokens`, one for every token type, such as `cache_read_input_tokens`. It also has one row each for `web_search`, `code_execution`, and `session_usage`. The printed `row.cost.amount` is a decimal string in cents, after discounts and before credits.